"Go through my skills and saved memory. Which still fit, and which were written for an older model?" is a prompt meant to find outdated instructions in a Claude Cowork setup. The concern behind it is that skills (procedures taught to Claude) and memory files written for a previous model frequently include fixes for that model's needs, and such leftovers can hold a newer model back. Anthropic suggests giving this audit to Claude Fable 5.